The Models API on Claude Platform answers programmatic queries about a model's limits and capabilities, including those of Claude Haiku 5.5. A script or service can use it to get this information at run time for `claude-haiku-5-5`. For reference, the published specifications of Claude Haiku 5.5 include a 1M token context window and a 128K token maximum output on the synchronous Messages API.